**`request_id` and reports about a 500 `api_error`**

`request_id` identifies a failed Claude Managed Agents (beta) call and lets Anthropic trace that request end-to-end. It belongs in any issue reported to Anthropic. One example is a 500 response with the type `api_error`, which signals an internal server error. The value is read from the top level of the JSON error body.

```json
{
  "type": "error",
  "error": { "type": "api_error", "message": "Description of what went wrong" },
  "request_id": "req_011CRv1W3XQ8XpFikNYG7RnE"
}
```